**Q: Surely the text my Claude agent writes between tool calls is pure waste if it only lands in logs nobody opens?**

It costs output tokens and therefore time, but it isn't always waste. Where nobody reads that commentary, an instruction telling the agent not to write it is a reasonable candidate to test on the Claude API. The risk is quality: commentary can help keep the model on track on long tasks, so removing it can make results worse. Run your eval, the scored set of tasks, with and without the instruction, and include long tasks. On models that write progress updates, those notes come back as thinking blocks, so read your target model's migration notes first.